A backend developer building on Claude Platform is puzzled. He assumed that a safety check could look at each request, decide, and forget it, so he wonders why Claude Fable 5.1 needs prompts to be kept afterward.

Claude Fable 5.1 is a Covered Model, Anthropic's term for a Claude model whose capabilities are a substantial step up from prior generations and create elevated risk if misused. Some forms of misuse only become detectable across many requests. For that reason, Covered Models require safeguards that operate over a retained window of usage data rather than on a single request at a time.

In practice, the window comes from retention: by default, prompts and completions for Claude Fable 5.1 are kept for at least 30 days, and automated safety systems assess that retained data. The developer should plan his application with that default in mind.